The max output token budget should be large when Claude Opus 4.8 runs at `max` or `xhigh` effort, two levels of the parameter that trades token spend for intelligence. A generous budget gives the model room to think and to act across its subagents and tool calls. Begin with 64k tokens, then tune the figure from that starting point.